**Q: Am I right that the Task 3 workflow file in the initiating-coverage skill is mostly about execution, and the deeper valuation theory is kept somewhere else?**

A: Yes. In Anthropic's anthropics/financial-services repository, `task3-valuation.md` is the workflow document for Task 3 (Valuation Analysis), and it says that it focuses on execution steps. For a deep dive on methodologies, formulas and theory, it links to a separate file, `valuation-methodologies.md`. That file is the reference for five topics: DCF (discounted cash flow) theory and formulas, calculation details for WACC (weighted average cost of capital), terminal value methods, comparable companies theory, and precedent transactions theory.